A marketing agency's margin report counts active client workspaces and comes out one too high. The developer traces the extra entry to a single campaign that shows up with two identifiers, one beginning with `claude_proj_` and the other with `chan_`. She first suspects that an account manager created a copy.

An upgrade explains it. In the Usage and Cost Analytics API (beta, header `analytics-usage-cost-2026-08-24`), a project that was upgraded can be listed in reports under both kinds of ID, and this is expected. The IDs appear in the `claude_project_id` field when a request groups by project.

Code that assumes one ID per project counts such a project twice and splits its spend. To see the campaign's cost as one figure, the agency's report should treat the `claude_proj_` ID and the `chan_` ID as the same project and add their rows.